Kenji once lost an afternoon to a scaffolding tool that installed an outdated library, and he wants to avoid a repeat with his new agent project. The `/new-sdk-app` command in the Agent SDK Development Plugin (agent-sdk-dev) of anthropics/claude-plugins-official, which creates Claude Agent SDK applications, addresses this in capital letters: "ALWAYS USE LATEST VERSIONS".

The instruction to Claude has several parts. Before installing any packages, Claude is to look up the latest versions with WebSearch or by checking npm or PyPI directly. After installation, it is to verify the installed version and tell the user. For a TypeScript project that can mean checking `package.json` or running:

```bash
npm list @anthropic-ai/claude-agent-sdk
```

For Python:

```bash
pip show claude-agent-sdk
```

Claude is also told to check the official documentation for version-specific requirements, such as the Node.js or Python version.